**What happens when the Knowledge Graph has no learning components for my standard? Does the check-for-understanding skill stop?**

It continues, and it tells you about the gap. In the k12-check-for-understanding skill (anthropics/k12-teacher-skills), Claude calls `find_learning_components_from_standard` on the Learning Commons Knowledge Graph to get the granular targets inside a standard. If that call returns nothing, the skill has Claude say so in the Step 3 focus proposal and choose from the standard's own sub-parts instead. The fallback keeps the normal process intact: Claude gives the same rationale for its choice and makes the same pause for confirmation.